Reviewing a pull request for a coaching platform, Kwame sees that each coach's Zoom credentials are written to a table as readable text. He wants a clear standard to cite in his review. The token-lifecycle guide in the partner-built Zoom plugin gives two rules for User OAuth and Device Flow tokens. First, tokens are stored per user in a database, so the app can look up the `access_token`, `refresh_token` and `token_expiry` belonging to the person making a request. Second, tokens are encrypted at rest, meaning while they sit in storage, with AES-256 as the minimum. The guide's pattern encrypts the value before writing it:

```javascript
const encrypted = encrypt(access_token, CIPHER_KEY);
await db.query('UPDATE users SET token = ? WHERE id = ?', [encrypted, userId]);
```

Kwame asks the author to replace the plain-text write with this approach.